Managing Workload Identity Federation service accounts, issuers and rules through the Claude Admin API is an organization-wide activity: a workspace binding has no effect on these endpoints and does not narrow what the caller can reach. Only a user or a service account with the admin role can receive the necessary access from Anthropic. That access takes the form of an OAuth bearer token, presented on every request, with the scope named `org:admin`.